Writing the file for a brewery's nightly stock report, a developer types relative paths for the agent, its sandbox and its secrets container, expecting all three to resolve alike.

Two of them do. `ant apply` (Anthropic CLI, `ant` 2.18.0 or later) syncs Claude Managed Agents files, and a deployment file names its agent and environment by a path relative to itself. The `vault_ids` field is different: it takes `vlt_...` IDs, not paths. He therefore applies the vault first and copies its ID from `claude-lock.json`, the file where `ant apply` records resource IDs:

```sh
ant apply vaults/team.yaml
jq -r '.resources["./vaults/team.yaml"].id' claude-lock.json
```

The reference lines in the frontmatter of `deployments/nightly.md` then read:

```yaml
agent: ../agents/summarizer.md
environment_id: ../environments/cloud.yaml
vault_ids: [vlt_...]
```

The copied ID replaces `vlt_...`, and `ant apply` fills in the other two IDs itself.